# Laying out a repository when Terraform creates the workspace

The resource `anthropic_workspace` in the Anthropic Terraform provider creates a workspace. On Claude Platform on AWS and on Claude Models on Google Cloud (Anthropic managed), `workspace_id` is a required provider argument, and the configuration that creates a workspace is separate from the one that uses it. Two directories make the split visible:

```
infra/
  workspaces/   # creates the workspace
  support-bot/  # uses it
```

## `workspaces/` on AWS

This block needs an existing workspace, so make the first one in the AWS Console. All four arguments are mandatory, and `aws_region` is that workspace's region.

```hcl
provider "anthropic" {
  platform       = "aws"
  aws_region     = "us-west-2"
  aws_account_id = "123456789012"
  workspace_id   = "wrkspc_01AbCdEf23GhIj"
}

resource "anthropic_workspace" "support" {
  name = "support"
}
```

The new workspace is created in the block's region, here `us-west-2`. After the apply, put its ID in the provider block of `support-bot/`.

## `workspaces/` on Google Cloud

The Default Workspace can be used here. All three arguments are mandatory.

```hcl
provider "anthropic" {
  platform             = "google_cloud"
  google_cloud_project = "my-project-id"
  workspace_id         = "wrkspc_01AbCdEf23GhIj"
}
```

The provider uses Application Default Credentials, and the account behind them needs an IAM role on the project. Because `anthropic_workspace` acts on the whole organization, as `anthropic_external_key` does, the account that applies this directory needs `roles/claude.admin`. Creating the extra workspace in the Claude Console is the alternative, as is pointing `support-bot/` at the Default Workspace.